**Q: I have a CMA session id. Can I predict what `cma-dispatcher` will call its Kubernetes object?**

A: Largely, yes. `cma-dispatcher`, the program in anthropics/anthropic-cli that polls a CMA environment's work queue and gives each session a Kubernetes Agent Sandbox pod, builds the name of the session's handle (the object that stands for the session in the cluster) from the session id. It lowercases the id, replaces each run of non-alphanumeric characters with `-`, and cuts the result so that twelve hex digits of `sha256(session id)` still fit within a 63-character label. The kind of object depends on `-claim-mode`: with `sandbox_claim` the name goes on the SandboxClaim, and with `direct` it goes on the Sandbox itself.